An application deployed to several clouds cannot reuse one string for Claude Opus 4.5 everywhere. On Claude Platform on AWS and on Microsoft Foundry, the undated `claude-opus-4-5` is the ID. Claude Models on Google Cloud includes the date, joined by a hyphen when Anthropic manages the offering (`claude-opus-4-5-20251101`) and by an at sign when Google manages it (`claude-opus-4-5@20251101`). The model behind these IDs is deprecated, so it functions but is no longer recommended.